A backend developer is leaving another AI assistant for Claude. He wants his coding stack and his "never use emojis" rule carried over, but would rather leave some family details behind.

Anthropic's recommended export prompt for Claude's memory import, which he runs in the previous AI service, asks for these categories:

- instructions about how to respond (tone, format, style, "always do X", "never do Y")
- personal details: name, location, job, family, interests
- projects, goals and recurring topics
- tools, languages and frameworks
- preferences and corrections he has made to the assistant's behavior
- any other stored context

His stack and style rules fall inside that list. The prompt can be customized to exclude sensitive information before importing into Claude, so he can remove the mention of family and ask the old service to leave those entries out. Imports are experimental, so Claude may not incorporate everything.